A memory store is the wrong place for a secret. In Claude Managed Agents, memory stores (public beta) persist across sessions and return their content verbatim into future contexts. A credential, API key or token written once is replayed into every later session that mounts the store, so none of these should ever be saved there. The supported home for such values is a vault credential of the `environment_variable` type.